# How to add a file-based subagent and get Claude to use it

These steps cover a filesystem-based subagent, a markdown file in `.claude/agents/` or `~/.claude/agents/`, for use with Claude Code or a Claude Agent SDK application.

1. **Check whether the directory exists.** On Claude Code versions before v2.1.329, an `agents` directory made while a session was running wasn't enough on its own: the session had to be restarted. If you run one of those versions and have just created the directory, restart.

2. **Pick an unused `name`.** A definition can fail to appear when an existing agent already has that `name`, so look through your current agents first.

3. **Validate the frontmatter.** The frontmatter is YAML, and invalid YAML is another reason a definition may never show up. Recheck it if the agent is missing.

4. **Write a precise description.** Claude matches tasks to subagents by their descriptions, so spell out exactly when this one should be used. "Use for reviewing database migrations and their rollback plans" tells Claude more than "Database helper".

5. **Ask for the subagent by name.** If Claude keeps finishing the task directly, make the request explicit in the prompt. An example is "Use the code-reviewer agent to check the authentication module".

Steps 1 to 3 concern a definition that doesn't load, while steps 4 and 5 concern one that loads but isn't chosen. If a valid file still isn't picked up, restart when the session was started with `--disable-slash-commands` or when the file sits under an added directory, since Claude Code doesn't watch for changes in either case.